A marketing analytics firm creates one allow rule for every client website that Claude needs to reach. With the newest client, the onboarding script gets status `400`:

```text
the bundle holds as many Bundle Domains as it can
```

The code is `domain_limit_exceeded`, from the Claude Tag API (beta, Claude Enterprise organizations only, `anthropic-beta: experimental-claude-tag-2026-10-21`). The rules are domain entries, called Bundle Domains in messages, and the Bundle that holds them is at its domain limit.

One remedy is to delete an entry first, for example one left from a former client. The other suits this firm well: add the host to an entry that already exists. That entry must have the action, ports, methods, and paths wanted for the new host. Since many client sites need identical treatment, the script can update a shared entry's `match.hosts` list and avoid creating another entry.